**Q: Azure VM, managed identity attached. Where do I fetch the Entra token to exchange for Claude API access?**

On VMs and VM Scale Sets, request it from the Azure Instance Metadata Service (IMDS), the platform's local token endpoint:

- URL: `http://169.254.169.254/metadata/identity/oauth2/token`
- Header: `Metadata: true`
- API version: `api-version=2018-02-01`

IMDS gives the workload a JSON Web Token issued by Microsoft Entra ID for its managed identity. Under Workload Identity Federation, you exchange that token at Anthropic's `POST /v1/oauth/token` for an access token and call Claude with it. These values apply to VMs and VM Scale Sets. App Service, Functions, and Container Apps can't reach IMDS and use a different endpoint.